**A friend on the Max plan says chat and Cowork are now one thing in Claude. We're on a Team plan and nothing looks different. Are we left out?**

You aren't excluded, but availability works differently on your plan. The new Claude experience, which combines chat and Claude Cowork, is rolling out to the Pro, Max, and Ultra plans, which explains what your friend sees. On Team and Enterprise plans, it's available where the **Chat and Cowork unified** setting is turned on. If that setting is off for your Team organization, you won't have the combined experience. To check which one you have, look at your message box: in the new experience it no longer shows separate "Chat" and "Cowork" options.